Steph Soderborg of Anthropic asked Claude Tag to read all Slack channels covering incident, escalation, support, and product-feedback, to get a picture of every product problem enterprise customers had reported in the previous week. Roughly 50 minutes later Claude posted a write-up organized by product area, with 23 open and 14 resolved issues condensed from about 120 raw findings. Each issue had a summary and a link to its originating thread. Asked to check its work, Claude surfaced 15 more issues, Anthropic reported on August 28, 2026.